**Code review notes: retry and model handling in a Claude API eval runner**

The change under review adds error recovery to a runner that sends test cases to the Claude API and grades the outputs. Five changes are requested.

**1. Immediate retry on API errors.** The loop resends a failed request with no pause. Please do not merge this: zero-delay retrying is worse than leaving the error unretried, because spend multiplies where nobody sees it and one 429 can bring down the whole batch. Add jittered backoff and an attempt cap.

**2. Whole-case re-runs overwrite the grade.** When a case fails, the runner repeats it and keeps the last result. Which attempt's grade lands needs to be an explicit rule. Default to strict, meaning a case that passed only on retry is recorded as a fail.

**3. Usage and attempts are dropped.** Only the final attempt's usage is stored. Count the usage of every attempt, and write the attempt count on the result row. That count lets us leave retries out of latency and see attempts run against attempts scored without waiting for the invoice.

**4. The served model is assumed.** The row copies the model name from the request. Read `model` from the response instead, confirm it on a smoke case, and assert it on each call afterwards. Allow documented alias-to-snapshot resolution; for anything else, including a provider fallback or capacity reroute, fail the attempt loudly.

**5. One follow-up check.** A score produced by the wrong model tells us nothing, and a quiet substitution might leave no other trace. If the provider exposes usage or billing records, reconcile our aggregate against them once.